A developer building a language-tutoring chat app wants to shrink each student's long conversation whenever a lesson ends. Her homemade version asks a second prompt for a recap and pastes it into the history by hand.

On-demand compaction, a beta feature of the Claude Messages API, does this job. Her app sends the conversation as it stands with the `compaction` parameter, and Claude returns one `compaction` block holding a readable summary and a signature, with no reply. The request body includes:

```json
"compaction": {"type": "summarize"}
```

The feature requires the beta header value `compact-2026-09-04`. That header belongs on the summarizing request and also on every later request that carries the signed block. When the next lesson starts, the tutoring app puts the block first in `messages`, unchanged, removes the messages it summarized, and still sends `compact-2026-09-04`.